The retention period for a retired Cloud KMS key or Cloud Storage bucket is looked up per project. A customer running Enterprise Frontier Safeguards (EFS, beta) on Google Cloud's Agent Platform retrieves the project's data controls, using the data controls API that is in beta on the Claude API, and keeps the resource working until the time listed for it. A C# or Go program finds that time in `ExpiresAt`, a Java or PHP program finds it in `expiresAt`, and the underlying field is named `expires_at`.